**Q: I put `"fileCheckpointingEnabled": false` in my settings, but I mostly use Claude Code through the VS Code chat panel and sometimes the desktop app. Is that the right way to stop file snapshots there?**

No, those two surfaces need the environment variable instead. For the VS Code extension's chat panel and the desktop app's Code tab, use `CLAUDE_CODE_DISABLE_FILE_CHECKPOINTING`. Add it to the `env` block of your user settings, `~/.claude/settings.json`, on the machine where the session runs:

```json
{
  "env": {
    "CLAUDE_CODE_DISABLE_FILE_CHECKPOINTING": "1"
  }
}
```

The variable stops snapshots in terminal sessions as well. These snapshots are what `/rewind` restores edited files from.